`egress-ca.key` is the private key file of the certificate authority that you create when installing `cma-egress`, the egress gateway for self-hosted Claude Managed Agents, on Kubernetes. Delete the file once the authority is created and stored in the cluster, because anyone who holds it can impersonate any website to your sandboxes. The matching certificate, `egress-ca.crt`, is valid for 825 days.